For a first local trial in which Claude calls a private MCP server through an MCP tunnel (Claude Platform, research preview), the fewest steps come from running Docker Compose and leaving the **Set up programmatic access** option off on the new tunnel in the Claude Console. That choice is called manual credential provisioning, and the quickstart uses it. When the goal changes from testing to production, two other guides apply instead of the quickstart: Deploy with Helm and Deploy with Docker Compose.